**Q: We've accepted Anthropic's BAA, and chat is covered. When Claude passes data to another vendor's tool through a connector, does the BAA follow it there?**

It does not. MCPs / Connectors are available to use in Claude Enterprise, but sending data to third parties through them isn't covered under Anthropic's Business Associate Agreement (BAA). Enterprise Search, also called "Ask Your Org," has the same status: you can use it, and data sent to third parties via the feature falls outside the BAA. For both, the administrators who enable the feature are responsible for ensuring their workforce uses it in compliance with applicable legal obligations.